**Troubleshooting: Claude Code stops or asks about your account**

Claude Code 2.1.339 (December 7, 2026) and 2.1.340 (December 8, 2026) changed several sign-in behaviors. Find your symptom below.

*The terminal asks a question before a conversation continues.* Version 2.1.339 added this prompt. It appears when the conversation is about to continue on a different account or organization than it started on. Your options are to exit, change login, or continue in a copy. The same version gave the "This session belongs to another account" dialog a "don't ask again" choice. To turn that dialog off, set:

```bash
CLAUDE_CODE_DISABLE_ACCOUNT_DIALOG=1
```

*Claude Code stopped after a Team or Enterprise login expired.* Version 2.1.340 made this the usual result. Before the change, Claude Code continued on a saved Console sign-in.

*Remote Control ended after an account switch.* Remote Control, which lets you start and follow sessions on your computer from claude.ai/code, was changed in 2.1.340 to stop when the computer signs in to a different account.

*Earlier messages are missing in the desktop app.* In the same release, Remote Control in the desktop app was changed to start without earlier messages that belong to another account.

*`/login` offers Google sign-in.* Version 2.1.340 added it for organizations that meet two conditions: they use Vertex AI, and they are managed in Anthropic's Enterprise Admin Console. This sign-in is used instead of your own gcloud credentials.